From 100 lines to 2000 lines: that was the increase in the point at which Claude Code truncates a file that a user @-mentions. A 500-line file, for example, ran past the old cutoff but fits within the new one. Anthropic's changelog for Claude Code, its terminal-based agentic coding tool, lists this update to @-mention file truncation under version 1.0.53.